Dmitri managed a publisher's translation unit until last month and used to run quarterly reports on how the unit worked with Claude. For a handover meeting he wants to reopen one, but he can't get to the page anymore. A copy he saved to his laptop in spring still opens.

Both results are expected in Claude Enterprise. Smart reports show how an organization uses Claude, and a non-admin delegate reaches them through the **Smart Reports delegated admin** permission. Once a former delegate no longer holds that permission, they can't open smart reports, and that includes the reports they ran themselves. Reports they already downloaded aren't affected.

Delegates can download their reports the same way admins can. A delegate who expects to leave the role and needs a report afterward should therefore download it while the permission is still in place.